**`onShareApp`, `onAppPopout` and `onRunningContextChange` (Zoom Apps SDK)**

`onShareApp`, `onAppPopout` and `onRunningContextChange` form the app events group of the Zoom Apps SDK. `onShareApp` reports app sharing status changes through `isShared`. `onAppPopout` reports the app popping out to a separate window, or back, through `isPopout`. `onRunningContextChange` provides `runningContext` when the running context changes, for example when a meeting starts while the app is in the main client.

```javascript
zoomSdk.addEventListener('onShareApp', (event) => {
  const { isShared } = event;
});

zoomSdk.addEventListener('onAppPopout', (event) => {
  const { isPopout } = event;
});

zoomSdk.addEventListener('onRunningContextChange', (event) => {
  const { runningContext } = event;
});
```